**Gateway routing to a region or project without Claude models**

An LLM gateway that forwards traffic to a region or project lacking enabled Claude models is the thing to check when every built-in model of the Claude for M365 add-in leaves its test requests unanswered. The add-in then has no Claude model to use, which on a gateway usually surfaces as the "Enter model name" screen during sign-in. Ask IT to verify the routing. This cause applies to gateways whose `gateway_api_format` is `bedrock` or `vertex`.